**Q: I'd love to have Westlaw Deep Research work out my filing deadline and tell me how the case will probably come out. Will it?**

Neither request fits. The `cocounsel-legal:deep-research` skill in the CoCounsel Legal plugin treats calculations as out of scope of Westlaw Deep Research, and its example is a deadline question: "What is the last possible filing date if…?" Outcome predictions are marked out of scope in the same way. These two categories differ from the other unsuitable requests in the skill's list, which each come with a suggestion such as Litigation Analytics or CoCounsel. For calculations and predictions, the skill names no alternative product.